### `httpx.Timeout(120)` and `timeout=(5, 60)` are not deadlines

`httpx.Timeout(120)` and the `requests` argument `timeout=(5, 60)` do not limit the full duration of a call. Their read timeouts work per chunk, and the clock restarts whenever a byte arrives. In a hand-written Python loop that polls Claude Managed Agents events, a response that keeps trickling in never trips either setting and can block forever. Prefer the Anthropic SDK's `client.beta.sessions.events.list`, and add an explicit wall-clock deadline if you do write the loop yourself.

```python
timeout = httpx.Timeout(120)  # read timeout resets on every byte received
```